For a six-week pilot of a home-appliance troubleshooting bot on Claude Platform on AWS, an architect proposes a throwaway Amazon S3 bucket: connect it, run the trial, erase every trace.

That exit doesn't exist on this platform. The bucket would be customer-owned storage for Enterprise Frontier Safeguards (EFS), which is in beta. On Claude Platform on AWS, once a workspace has used a storage destination (the bucket's listing under **Storage destinations**), it can't be deleted. After the pilot, it would keep showing **Draining**, the status for a bucket that no workspace uses now but one did.

A **Draining** bucket has to keep its versioning, lifecycle rules, KMS key and IAM roles. The pilot plan should therefore assume that the bucket and Anthropic's access to it stay. Before removing that access, talk to your Anthropic account team.